Analysts who want Claude to help with Google Analytics 4 (GA4) can find a set of 12 skills for that work in the Claude marketplace. The range runs from funnels, key events and ecommerce to traffic and attribution, and it also takes in tagging audits, QA of reports, work with the Data API and reconciliation against BigQuery. All 12 come in one plugin from the developer Automations.app, named Google Analytics Skills – Automations.app.